Range filters in the Claude Platform Compliance API are written in dot notation, as in `created_at.gte`. Putting the operator in brackets gives a name that the endpoint does not define, and the request fails with a 400 `invalid_request_error`:

```text
Unknown query parameter: 'created_at[gte]'. Did you mean 'created_at.gte'?
```

One part of the platform differs. The Safety Cases API uses brackets for its range filters, so `updated_at[gte]` is the correct form there.